**The lower effort levels of Claude Sonnet 5**

Below its default effort of `high`, Claude Sonnet 5 offers two cheaper settings. (Effort is the Claude API parameter that trades capability for speed and cost.) The `medium` level serves cost-sensitive use cases, where spending fewer tokens is worth giving up some intelligence. The `low` level is narrower: it is meant for short, scoped tasks and for latency-sensitive workloads that are not intelligence-sensitive.

Level names do not carry over one to one from the previous model. As a rough guide for migration, Claude Sonnet 5 at `medium` is comparable in intelligence to Claude Sonnet 4.6 at `high`, while Claude Sonnet 5 at `high` is comparable to Claude Sonnet 4.6 at `max`. A benchmark of the two models should pair runs by observed thinking length, not by effort name.

Claude Sonnet 5 takes its effort setting strictly, and most of all at the bottom of the range. Given `low` or `medium`, it confines its work to what was asked and does not go past the request. Latency and cost benefit from that restraint. The drawback appears when a moderately complex task runs at `low`, where the model carries some risk of under-thinking.

Shallow reasoning on a complex problem calls for a parameter change first. Move effort up to `high` or `xhigh` instead of prompting around the weakness; raising effort is likewise the first lever when a hard workload under-thinks at `medium`. When latency forces effort to remain at `low`, targeted guidance in the prompt is the fallback:

```text
This task involves multistep reasoning. Think carefully through the problem before responding.
```